**Will a retired Claude model ever come back?**

People who lose access to a Claude model they valued may hope to use it again. Restoring public access to past models, in some form and at some future point, is a goal Anthropic has stated. It describes that goal with the word "someday" and keeps it separate from what is possible now. The related work already under way is what Anthropic calls early steps toward ensuring model preservation after retirement.